**One of Claude's summaries had no factual errors but made one party's argument sound much stronger. Is there a criterion that catches this?**

Yes, it's called bias and fairness. Under this success criterion for Claude's legal summarization, a summary should give an unbiased and fair depiction of the legal arguments and positions. A summary that tilts toward one side falls short of it.

Bias and fairness is separate from factual correctness, which checks that facts, legal concepts and key points are represented accurately. It is also separate from legal precision, which checks terminology and references to statutes, case law or regulations. Your example shows why it gets its own line in a review: the individual statements can be accurate while the overall picture of the positions is uneven.